**Our prompts and logs already say `s3_upload`. Any way to make the Java class produce that?**

*The class is `S3Upload` and I'd rather leave it alone.*

Annotate the class with `@JsonTypeName`. Left to itself, the Anthropic Java SDK names this tool `s3upload`, since its snake-case conversion adds no underscore before an uppercase letter that follows a digit. The annotation replaces the derived name, and the SDK takes its value exactly as written:

```java
@JsonTypeName("s3_upload")
static class S3Upload {
    public String bucket;
}
```

Register the class as usual with `addTool(S3Upload.class)` on the beta `MessageCreateParams` builder. Claude's tool calls then carry `s3_upload`, and `toolUseBlock.name()` returns it, so any code that dispatches on the old `s3upload` string needs updating.